**Single-shot `query()` and error results in the Claude Agent SDK**

A single-shot `query()` call in the Claude Agent SDK delivers messages that your code reads in a loop. When the run ends with an error result, the SDK yields that result first and then throws. Wrap the whole loop in a try block so the exception is handled. TypeScript uses try/catch, shown here, and Python uses try/except.

```typescript
import { query } from "@anthropic-ai/claude-agent-sdk";

try {
  for await (const message of query({
    prompt: "Find and run the appropriate database query"
  })) {
    if (message.type === "result" && message.subtype === "success") {
      console.log(message.result);
    }
  }
} catch (error) {
  console.log(`Session ended with an error: ${error}`);
}
```